/journal-entry is a skill in the Finance plugin for Claude Cowork. It prepares journal entries for month-end close, with proper debits, credits and supporting documentation. The skill is one of eight close-week skills that ship with the plugin, and like the others it is structured to read source documents and produce a structured accounting record.